**Q: A teammate asked which user triggered a particular shell command last week. I call `logging.basicConfig` in our Claude bash tool wrapper, so I figured it was saved somewhere. I can't find it, though.**

With that setup, nothing is saved unless you capture it. Take this Python configuration:

```python
logging.basicConfig(level=logging.INFO, format="%(asctime)s %(message)s")
```

Its records go to `stderr` by default. To keep audit records for the Claude API's bash tool (`bash_20250124`), point them at a file or at your logging pipeline.

Your teammate's question also needs more than the command text. Add whatever links a record to the request in your application, such as the end user and the `tool_use_id`, the identifier that pairs your `tool_result` with the `tool_use` block in which Claude requested the command.